**Decision guide: choosing the format of the tax-prep accountant packet**

The tax-prep skill in Anthropic's small-business plugin produces an accountant packet, the tax preparation material that an owner hands to a CPA. Its format is settled by a stored setting. The skill tells Claude to read `Output preference` in the `## Business context` block, following the shared style guide rule in `../../shared/artifact-style.md`, and never to default to a markdown file.

**The default applies.** Claude should build a visual artifact, meaning the packet cover rendered as an HTML page in the house style. The page opens with the not-tax-advice line. The estimate is the lead stat tile, shown with its due date, and the page also carries the assumptions table and the accountant checklist as rows. The packet documents themselves keep their own formats.

**The preference is docx or md.** The same content goes out as a DOCX file or a markdown file.

**The preference is notion.** Claude creates a Notion page via the connector, in a named destination, and never overwrites.

**The preference is canva.** Claude creates a Canva Doc via the Canva connector. Each run makes a new design named with the date, and tables become lists.

**Notion or Canva is preferred but not connected.** The skill falls back to the visual artifact and has Claude say that the missing connection is the reason.

**The preference is "Best for skill".** The answer is again the visual artifact. The skill's reasoning is that this output is a review page for the owner before it goes to the accountant.